An agency lets contractors use Claude Code on its Google Cloud's Agent Platform account. Rafael, who owns the budget, checks the cloud bill each Friday and messages people to slow down when it climbs. He wants to see who spent what and to have a ceiling for each person enforced without his messages.

A Claude apps gateway covers both needs. It is self-hosted, so Rafael's team runs it. For Claude Code on Amazon Bedrock, Google Cloud's Agent Platform, and Microsoft Foundry, it provides:

- per-user usage attribution
- OTLP metrics with token counts
- per-user spend limits

The spend limits replace his Friday messages. When spending reaches a cap that he set on the gateway, the gateway blocks the developer's requests until he raises the cap, or until the cap resets if it's above $0.